**Debugging Zoom Meeting SDK Web error 3712**

Error 3712 means that the Zoom Meeting SDK for Web found the signature invalid. The Zoom plugin's error-code reference, in Anthropic's knowledge-work-plugins repository, gives four debug steps in order. First, verify the SDK Key and Secret in the Marketplace. Second, review the code that generates the signature. Third, make sure the server's time is accurate by syncing it with NTP. Fourth, test with Zoom's official auth-endpoint-sample, found at github.com/zoom/meetingsdk-auth-endpoint-sample.